Leave every certificate in place and ask your Anthropic account team for the check: that instruction overrides the usual tunnel check in one situation. It concerns Claude Enterprise research preview MCP tunnels with a **Beta token** or the banner "Use connect tokens for this tunnel," at the point where a leak response requires checking the tunnel. Certificate revocation waits until the check. The deciding condition is the tunnel's version, namely any release before 3.0.0.